The Atlassian connector in the Claude marketplace, which is Atlassian's Rovo MCP Server, lists six tools whose names refer to Jira:

- `getJiraIssue`
- `createJiraIssue`
- `editJiraIssue`
- `transitionJiraIssue`
- `addOrEditJiraIssueComment`
- `searchJiraIssuesUsingJql`

Jira is one of the apps for which Claude sees a core set of tools directly, and these tools run with the user's existing Atlassian permissions.